# Work items in self-hosted environments

In the Claude API, the work resource represents a unit of work in a self-hosted environment. Its type is named `BetaSelfHostedWork`. Two events put a work item in the queue: a session is created, or a long-dormant session receives new messages. The environment worker polls for work, which it executes in a self-hosted sandbox.

One way to see the resource is the beta Update Work Item endpoint, `POST /v1/environments/{environment_id}/work/{work_id}`. It merges changes into a work item's metadata, identifies the item by two string path parameters (`environment_id` and `work_id`), and responds with the `BetaSelfHostedWork` object. An example 200 response, with placeholder values, looks like this:

```json
{
  "id": "id",
  "acknowledged_at": "acknowledged_at",
  "created_at": "created_at",
  "data": {
    "id": "id",
    "type": "session"
  },
  "environment_id": "environment_id",
  "latest_heartbeat_at": "latest_heartbeat_at",
  "metadata": {
    "foo": "string"
  },
  "secret": "secret",
  "started_at": "started_at",
  "state": "queued",
  "stop_requested_at": "stop_requested_at",
  "stopped_at": "stopped_at",
  "type": "work"
}
```

The top-level `type` is "work", while the nested `data` object has an `id` of its own and the `type` "session". The `state` in this example is "queued". Six fields end in `_at`: `created_at`, `acknowledged_at`, `started_at`, `latest_heartbeat_at`, `stop_requested_at` and `stopped_at`. The remaining fields are `id`, `environment_id`, `metadata` and `secret`. Although `secret` appears in the response, Update Work Item does not accept it as a credential.